For Zoom Video SDK callbacks such as `onSessionJoin` to fire at all on Windows, the application has to keep processing its pending Windows messages. The Zoom plugin's Session Join Pattern example does so with an outer loop controlled by the exit flag `g_exit` and an inner loop that drains the queue, followed by a short sleep:

```cpp
// This is NOT optional!
while (!g_exit) {
    MSG msg;
    while (PeekMessage(&msg, NULL, 0, 0, PM_REMOVE)) {
        TranslateMessage(&msg);
        DispatchMessage(&msg);
    }
    Sleep(10);
}
```

This code is the Windows message loop, which the example labels mandatory.